**Queueing the next task for an agent that hit its limit**

A job runner that feeds tasks to a Claude Managed Agents (beta) session can't slip another task in once spend has reached or passed the budget. Sending it as a `user.message` returns a 400 error, and so does any other event that would start work. The error lists what the session still takes, namely events that close out work in progress: `user.tool_confirmation`, `user.tool_result`, `user.custom_tool_result` and `user.interrupt`.